An organization owner in Claude for Government may turn **Claude Desktop** on and find that members still don't get it. That happens when an administrator has already turned the product off at a higher level that applies to those members, such as the tenant, because an on saved further down the chain cannot override that off. Config settings that enable or disable a whole product under this rule are called product switches.